Tenants of a property-management firm report repairs through a chat assistant deployed on Microsoft Foundry (hosted on Azure) with Claude Sonnet 5. A second, hand-written prompt currently asks for a recap, which the code pastes over the old messages whenever a work order is filed.

On-demand compaction can replace that workaround. On Microsoft Foundry (hosted on Azure) it is available in beta through the Messages API for seven models: Claude Opus 5.5, Claude Opus 5, Claude Opus 4.8, Claude Sonnet 5.6, Claude Sonnet 5.5, Claude Sonnet 5 and Claude Haiku 5.5. Claude Sonnet 5 is among them.

When a work order is filed, the assistant sends the conversation with `"compaction": {"type": "summarize"}` and the `compact-2026-09-04` beta header. The response holds one `compaction` block with the summary and a signature. It goes first in `messages` exactly as received. Tenant photos in the summarized messages are lost and need re-uploading if still relevant.